**Question:** We're doing a documentation review on oncology charts, and I keep wondering if our breast cancer codes are as detailed as they could be. How do I get Claude to help?

**Answer:** Connect the ICD-10 connector in Claude and ask for the code hierarchy. A prompt such as "Show me the hierarchy of breast cancer diagnosis codes to identify if we're using the most specific code" lets a Clinical Documentation Improvement (CDI) specialist or auditor compare a charted code against its whole family. The connector's `get_hierarchy` tool returns the family tree under a category prefix, with parent-child relationships. This matters because shorter category header codes are organizational groupings and aren't valid for billing; only fully specified codes are. The codes come from the 2026 ICD-10-CM set.